# Decision Guide: Does an Idea Belong to the MCP Interceptors Working Group?

The Interceptors Working Group of the Model Context Protocol (MCP) standardizes the interception, validation, and transformation of context operations at key points in the agentic lifecycle. These questions, based on its charter of 2026-04-21, sort ideas by owner.

**Is the idea about how one client runs its hooks?** The group does not take it. It standardizes the protocol-level interface and leaves host internals alone. Claude Code's internal hook execution engine is an example of a client-specific detail outside its scope.

**Does it change the transport wire format or the session model?** Those changes are owned by the Transports WG.

**Is it general-purpose middleware or proxy infrastructure?** Anything beyond what the MCP protocol requires is out of scope.

**Does it concern where interception happens at the transport level?** This topic is in scope and calls for coordination with the Transports WG, because the delivery behavior of MCP message flows depends on the transport.

**Does it involve gateways?** Gateways are a key deployment model for interceptors. The group coordinates with the Gateways IG on gateway-based interceptor patterns and on routing, policy, and observability.

Once an idea has a home in the group, its type determines who decides.

| Kind of decision | Who decides |
| - | - |
| Technical design within scope | WG consensus |
| Additive spec change | WG consensus, then Core Maintainer approval |
| Breaking or fundamental spec change | WG consensus, then Core Maintainer approval and wider review |
| Scope expansion | Core Maintainer approval |

An idea that would require widening the group's scope falls under the last row.